**The Claude app's name, handle and avatar in Slack**

The Claude app used by Claude Tag has one identity across Slack: its name, its @-handle and its avatar are the same in every workspace. Claude Tag offers no rename or rebrand setting. Admins can customize other things per channel or workspace, such as connectors, plugins and custom instructions, but these three stay fixed.